**Worked example: a government agency with Red Team Access in the Cyber Verification Program**

A government agency holds Red Team Access in Anthropic's Cyber Verification Program (CVP). It has a FISMA Authority to Operate with an annual independent Inspector General assessment against NIST SP 800-53. Its security lead wants to know what this covers.

**What is satisfied.** For government entities, such an authorization, or an equivalent national scheme, satisfies exactly three Red Team requirements: Managed Devices, Background Checks, and Incident Procedure.

**What two of those would otherwise demand.** Background Checks requires every Approved User (a person admitted under the grant), contractors included, to have passed an identity check and, where lawful, a criminal-history check. If local law restricts criminal checks, identity, right-to-work, or employment verification is accepted. Separately from the FISMA route, government vetting or a clearance meets this requirement for an Approved User. Incident Procedure requires a documented procedure for suspected compromise or misuse of the grant, and it must cover credential revocation and seat suspension.

**What remains.** All other requirements continue to apply. Suppose an analyst transfers to another unit. The analyst has not left the agency, but offboarding covers reassigned Approved Users as well as departed ones. The agency therefore has three (3) business days to remove the analyst, along with the analyst's workload identities, from the Granted Workspace, meaning the workspace covered by the grant. The Authority to Operate does not change that deadline.

**A variation.** If the agency's authorization had no annual independent Inspector General assessment and no equivalent national scheme applied, it would not match the stated condition, and the agency would meet the three requirements directly.